**Walk me through enabling EFS for our own use on Claude Platform, start to finish.**

Enterprise Frontier Safeguards (EFS) is the beta Zero Data Retention offering for eligible organizations, and getting it takes three steps:

1. Open the Programs page in the Claude Console at platform.claude.com/settings/programs. If **Enterprise Frontier Safeguards** does not appear there, apply for it.
2. Wait for Anthropic to confirm that your organization is eligible. An Organization Admin then accepts the terms from the same Programs page.
3. Follow the EFS setup guide for your platform. EFS requires a bucket that you own.

Accepting the terms on Claude Platform gives access only to organizations that don't process protected health information (PHI), and a Business Associate Agreement with Anthropic does not change that.